**Skill or subagent: how do I choose?**

Anthropic's "Skills explained" guide (March 5, 2026) recommends Skills when you want capabilities that any Claude instance can load and use. A Skill is a folder of instructions, scripts and resources, and the guide likens Skills to training materials that make Claude better at specific tasks across all conversations. Subagents are the recommendation when you need complete, self-contained agents, designed for specific purposes, that handle workflows independently. The guide compares those to specialized employees with their own context and tool permissions. Security review procedures that several agents need would fit a Skill, while independent task execution with specific tool permissions fits a subagent.